**`managed-agents` tools missing from Claude Desktop**

`managed-agents` is the name under which the Claude Managed Agents TypeScript MCP server quickstart (anthropics/claude-quickstarts, `managed-agents/mcp-server-typescript`) is registered in Claude Desktop. If Desktop shows none of its tools, either the config path is wrong or `bun` is not on PATH for the Desktop process. The quickstart advises using an absolute path to `bun` and checking Desktop's MCP logs. The relevant lines of the server's entry in `claude_desktop_config.json` look like this:

```json
"command": "/absolute/path/to/bun",
"args": ["run", "/absolute/path/to/managed-agents/mcp-server-typescript/src/server.ts"]
```